**Flashcards for new Claude Tag administrators**

All cards concern the Claude Tag API, in beta and available to Claude Enterprise organizations only.

**Front:** A Slack guest joins a channel. Which setting silences Claude for every member?
**Back:** `guest_policy` set to `{"type": "restrict"}`, shown as **Restrict** in claude.ai. With `{"type": "allow"}` (**Full access**), Claude answers.

**Front:** Can guest restrictions take effect with zero guests?
**Back:** Yes, they can in channels shared through Slack Connect or across an Enterprise Grid.

**Front:** What can a channel inherit from its setup under another workspace of its Enterprise Grid?
**Back:** Only an `enabled` value of `true`. It overrides the organization's Slack defaults when neither the channel nor its own workspace sets `enabled`. A read with inherited values returns it, but in channels shared across workspaces Claude might follow the Slack defaults alone, which no response shows.

**Front:** Is `reply_mode` a string?
**Back:** It is an object, for example `{"type": "mention_only"}`, with four possible types.

**Front:** Name two unmentioned replies possible under `mention_only` (**Only when @-mentioned**).
**Back:** A reply in a thread that Claude is already part of, and a reply to a person's message in a code channel (a channel started from another channel).

**Front:** What does `thread` (**Start a thread session for every top-level message**) do?
**Back:** Where available, it starts a session in a thread under each new top-level message from a workspace member. Some messages don't start one.

**Front:** The instruction source list names a workspace and a channel. How do you separate their text?
**Back:** Read each level's stored values; check claude.ai for the Slack defaults. The list gives only the order, broadest first. It's empty when no level contributes, and a stored read can name only the channel or workspace itself.